**Which of the tools in the research-agent PDF skill's license list is GPL, if any?**

Just poppler-utils. The PDF skill's REFERENCE.md in the research-agent demo of anthropics/claude-agent-sdk-demos lists it under the GPL-2 License, and it is the only GPL-licensed entry among the eight tools named there. The other seven are given BSD, MIT or Apache labels: pypdf and reportlab are BSD, pdfplumber and pdf-lib are MIT, qpdf and pdfjs-dist are Apache, and pypdfium2 is Apache/BSD.